Felix, a customer success manager, asks his company's search project in Claude about a client renewal. The answer skips a Google Drive proposal that he knows exists.

When results in Claude enterprise search (Team and Enterprise plans) seem incomplete, Felix first verifies that he connected the relevant services through the onboarding flow and authenticated successfully with each one. He then confirms that he has permission to access the proposal in the original system. If access is fine, he sharpens the query by naming which tools to search, adding a date range or specific keywords, or breaking it into smaller parts. Should the connected tool itself not be working, he revisits Settings > Connectors to verify its authentication status and tries disconnecting and reconnecting the problematic connector.